**Q: How does Claude for Manufacturing follow up with suppliers who miss the quote deadline?**

For each supplier past due, the supplier-quote-request skill drafts a follow-up email, called a chase, for the buyer to send. It appears between its own delimiters:

```
=== SUPPLIER CHASE — SENDABLE — VEND-5141 Example Metalworks ===
…
=== END ===
```

The chase restates the event reference, the package, the original due date and a new date. The buyer chooses that new date: the skill has Claude ask for it or leave a blank to fill in. The chase is recorded as drafted, and it is recorded as chased only when the buyer says they sent it.